A `subject_prefix` of `spiffe://prod.example.com/*` matches every workload in that SPIFFE trust domain when used in an Anthropic Workload Identity Federation rule. Keep the rule's `match` block as narrow as the use case allows. Pinning the rule to a single workload takes the full SPIFFE ID, with no trailing `*`:

```json
"match": {
  "subject_prefix": "spiffe://prod.example.com/ns/inference/sa/worker",
  "audience": "https://api.anthropic.com"
}
```